A radio station's playlist-commentary script reaches Claude through InvokeModel on Amazon Bedrock. Its developer copies a tip from another project, attaches an HTTP header named `anthropic-beta`, and wonders whether that is the right place for a beta flag.

That header belongs to `bedrock-mantle` and Claude Platform on AWS. The script uses the `bedrock-runtime` offering, whose API surface is Bedrock Converse / InvokeModel at `bedrock-runtime.{region}.amazonaws.com`. There, beta features are enabled through the `anthropic_beta` field, spelled with an underscore, in the InvokeModel request body. This covers only the beta features Amazon Bedrock supports.

The rest of the setup stays as it is. The client can be `AnthropicBedrock` or the Bedrock SDK, and requests authenticate with AWS IAM using SigV4 signing or with an Amazon Bedrock API key.